Less time on tedious tasks and more on strategic, enjoyable work is what employees reported after Claude was deployed at the manager of Norway's sovereign wealth fund. One of them described leaving behind "tedious requirements writing" in favor of "improving our processes, following up more on vendors, or doing greater budgeting." The speaker, quoted in Anthropic's financial services guide to building autonomous AI agents, was the Head of Service Provider Management at Norwegian Bank Investment Management (NBIM).